Anthropic's AI-native SDLC playbook (August 21, 2026) argues that a security scan is "a point-in-time statement about a codebase under a particular model," and that both halves go stale. The code changes every week, and each model generation finds vulnerabilities the previous one missed. The playbook therefore recommends running scans on a schedule, with no human in the invocation path, and sending the findings through the same gates as any other change to the codebase. It contrasts this with traditional practice, where scanning is an event launched before a release or an audit.